A developer who runs Claude Haiku 5.5 or Claude Sonnet 5.5 with non-adaptive thinking, and retains turns after compaction (beta), must protect those turns by hand. Either all conditions for kept thinking are satisfied, including sending the turns unchanged directly after the summarized messages, or the `thinking` and `redacted_thinking` blocks come out of them. The mismatch controls can't be relied on here, because on these models the beta `block_binding` field functions only when thinking is `{"type": "adaptive"}`.